**Finding the words to read aloud**

A commute-listening app speaks Claude's summary of an article and offers to read out the whole piece as well. The developer looks for the text directly inside the tool result and finds another object instead.

With the Claude API's web fetch tool, the page text sits two levels down. In a successful `web_fetch_tool_result` block, `content` is a `web_fetch_result` holding `url`, `retrieved_at` and a second `content` of type `document`:

```json
{
  "type": "web_fetch_result",
  "url": "https://example.com/article",
  "content": {
    "type": "document",
    "source": {
      "type": "text",
      "media_type": "text/plain",
      "data": "Full text content of the article..."
    },
    "title": "Article Title",
    "citations": { "enabled": true }
  },
  "retrieved_at": "2025-08-25T10:30:00Z"
}
```

The app announces `title` and reads `source.data`. It should check the source first, because a PDF arrives as type `base64` with `media_type` `application/pdf` rather than as plain text.